**Code review: are these search result labels good enough?**

*A teammate fills Claude API `search_result` blocks with titles like "doc 14", and `source` is sometimes a temporary link, sometimes a file path. The requests succeed, so I suspect it's only cosmetic. Worth fixing?*

Fix it, because each citation carries the `source` and `title` you supplied. Three habits help:

- Use clear, permanent source URLs, written in one format across the whole application.
- Give every result a descriptive title that accurately reflects what's inside.
- Keep formatting consistent from result to result.

A better-labeled block looks like this:

```json
{
  "type": "search_result",
  "source": "https://docs.company.com/pricing",
  "title": "Pricing Plans",
  "content": [{ "type": "text", "text": "..." }],
  "citations": { "enabled": true }
}
```